**GitHub release tarballs and Claude Code plugin installs**

A tarball attached to a GitHub release can't be used as the npm package for a Claude Code plugin. The refusal covers tarball links on five hosts: github.com, gist.github.com, gitlab.com, bitbucket.org, and git.sr.ht. Links to GitLab's npm registry, which fall under `gitlab.com/api/v4/`, are exempt even though they're on gitlab.com. Claude Code applies the rule when it checks the `package` value of an `npm` plugin source in a marketplace's `marketplace.json`, before it fetches anything.